Programmatic tool calling is one of five capabilities that an Azure-hosted Claude deployment in Microsoft Foundry rejects with `400 Bad Request`. The others are code execution, Agent Skills, the Files API, and web search or web fetch tool versions later than `web_search_20250305` and `web_fetch_20250910`. The error is returned by design. All of these capabilities are available on Foundry deployments that use the Hosted on Anthropic option.